**Mixed fleet: Macs, Linux boxes, Windows, some WSL. Where does the Claude Code policy file go?**

Save it as `managed-settings.json` in the system directory for each operating system:

* **macOS**: `/Library/Application Support/ClaudeCode/managed-settings.json`
* **Linux and WSL**: `/etc/claude-code/managed-settings.json`
* **Windows**: `C:\Program Files\ClaudeCode\managed-settings.json`

WSL uses the same path as Linux. To distribute the file, use whatever tooling already places files on your fleet. This file holds managed settings, the organization-wide values that Claude Code applies above user, project, local, and `--settings` values, apart from a few security-sensitive exceptions where a stricter lower-level value still counts.